**Q: Claude Platform on AWS: what shows up in CloudTrail without extra setup?**

Operations classified as Management events do, because AWS CloudTrail logs those by default. On Claude Platform on AWS, which is the Claude API operated by Anthropic and reached through your AWS account, the Management category covers operations on:

- workspaces
- external keys
- telemetry destinations
- compliance
- vaults
- webhooks
- rate limit increase requests

Vaults and webhooks deserve attention, since they are the exception among Claude Managed Agents operations. The rest of Managed Agents belongs to the other category, Data events, along with inference calls. Data events need logging configured explicitly. In both categories, CloudTrail sees only requests that travel through the AWS gateway.